To declare a service account and an agent side by side in Terraform, provided the Claude API workspace already exists, split authentication across two blocks of the beta `anthropics/anthropic` provider. Managed Agents resources use the block without an alias, which at a terminal follows the active `ant` profile, so keep the workspace login active. The other block has `organization_id`, a `profile` for the organization-level credential and `alias = "admin"`. Every organization resource and data source selects it with `provider = anthropic.admin`.